**Q: Every executor upgrade makes me recheck the advisor pairing. Which advisor survives a move all the way from Claude Haiku 4.5 up to Fable 5.2?**

Two do: Claude Mythos 5.2 (`claude-mythos-5-2`) and Claude Fable 5.2 (`claude-fable-5-2`). The advisor tool (beta) requires a valid pair between the executor, which performs the task, and the advisor, which offers guidance. These two models are accepted as advisor by every executor in the tool's compatibility list, spanning the Haiku, Sonnet, Opus, Fable and Mythos families.

No other model has that reach. Once the executor is Fable 5.2 or Mythos 5.2, they're the only advisors allowed, so a setting like `claude-opus-5-5` that worked on Haiku 4.5 would trigger a `400 invalid_request_error` at that step.